Searching a company's contacts in Zoom goes through one API, Search company contacts, and two classic OAuth scopes list it as their only associated API. Which one fits depends on reach. The classic-scopes reference in the partner-built Zoom plugin for Claude gives `contact:read` for viewing the current user's contacts and `contact:read:admin` for viewing the contacts of all users.